**Q: I expected full CRUD on threads inside a Managed Agents session. Can I create or delete a thread from the Python SDK?**

The Anthropic Python SDK lists no create, update or delete method for session threads. The beta resource `client.beta.sessions.threads` has three methods, all under `/v1/sessions/{session_id}/threads` and all dealing in `BetaManagedAgentsSessionThread` objects:

- `retrieve(thread_id, *, session_id)` fetches one thread.
- `list(session_id, **params)` returns a session's threads as a `SyncPageCursor`.
- `archive(thread_id, *, session_id)` archives a thread with a POST to `/v1/sessions/{session_id}/threads/{thread_id}/archive`.

Sessions themselves differ, as `client.beta.sessions` does include `create`, `update` and `delete`.

```python
threads = client.beta.sessions.threads.list(session_id)
client.beta.sessions.threads.archive(thread_id, session_id=session_id)
```